**One session for the whole change (Claude Code, monorepos)**

Giving Claude the whole change in one session is a Claude Code technique for edits that span packages. The developer hands over the shared edit, for example an updated shared type, together with the call sites that depend on it. Because Claude handles all the pieces in the same session, the decisions behind each edit stay consistent. Splitting the work up package by package would instead leave Claude re-deriving those decisions for each package.